A graduate student runs a data-cleaning program inside a sandbox and every attempt to save its output fails, although it reads the input files without trouble. He has not blocked anything and wonders why.

In Anthropic Sandbox Runtime (srt), writes follow an allow-only model: they are denied everywhere by default, and an empty `allowWrite: []` means no write access at all. He has to name the places explicitly. Allowing the current directory and `/tmp` goes in `~/.srt-settings.json`:

```json
{
  "filesystem": {
    "denyRead": [],
    "allowWrite": [".", "/tmp"],
    "denyWrite": []
  },
  "network": {
    "allowedDomains": [],
    "deniedDomains": []
  }
}
```

Should he later want one folder within those paths left untouched, he lists it in `denyWrite`, which creates exceptions within allowed paths. The deny takes precedence.